**What is the Anthropic Terraform provider for, and is it stable enough that I can stop watching for changes?**

The Anthropic Terraform provider manages your Anthropic organization and your Claude Managed Agents resources as code, so they are described in Terraform configuration files. You should keep watching for changes, because the provider is in public beta and is pre-release software. Anthropic warns that, as development continues, there may be breaking changes that require updates to your configuration. It is provided under your agreement with Anthropic, such as the Commercial Terms of Service, and the Beta Services section of the Service Specific Terms. Anthropic asks for suggestions, bug reports and feature requests as issues on the `anthropics/terraform-provider-anthropic` GitHub repository.